**When should I worry about safety with late tool results?**

*We've shipped plenty of tool loops. Now we're adding async tools on the Claude Messages API, where the app answers a slow call immediately and sends its output later. Which of our tools deserve extra care?*

Two kinds. The first is any tool that takes a risky step, with a deploy or a payment as clear examples, and this is where safe handling matters most. The second is any tool that returns text from outside your control.

Check your tool list against both descriptions. Anthropic's guide "Handle async tool output safely" covers these cases, and the recommendation is to read it before you build, especially if a risky step is involved.